An analyst at a sports club wants his player-statistics widget to keep working no matter how broad the question is, and he needs a rule for what to give up first when the data is too big. The `build-mcp-app` skill's payload-budgeting reference, from the mcp-server-dev plugin in anthropics/claude-plugins-official, recommends that an MCP app server cap its own tool-result payload at about 130KB, below the roughly 150,000-character limit of claude.ai and Claude Desktop. It then degrades in a fixed order. First, ship full rows when `JSON.stringify(rows).length` is under the cap. Second, prune columns down to those the rendering spec, the description of the chart, actually references. Third, and only as a last resort, truncate rows.